**Review comments on a draft Claude Tag rollout runbook**

The draft below plans a rollout of Claude Tag (Claude working in Slack channels, on Team and Enterprise plans) for a company whose Slack is on Enterprise Grid and whose team used the earlier Claude in Slack.

```text
1. Skip the Slack install, because the Claude app is already there.
2. A Slack Org Admin sends "@Claude connect". Paste the workspace_ code.
3. Launch with only our private pilot channel.
4. On launch day, ask the network team to update the IP allowlist.
```

**Line 1.** Don't skip this. Teams coming from the earlier Claude in Slack go through the same setup steps and keep their existing app. With the app already present, **Add to Slack** should still be clicked: it reinstalls over the existing app with its current permissions and preserves settings. On Enterprise Grid, installing takes two Slack actions.

**Line 2.** This names the wrong code. On Enterprise Grid, an Org Owner or Org Admin who sends `@Claude connect` gets two pairing codes back. The `workspace_` one pairs just the workspace in which the command was sent. The `enterprise_` one pairs the entire Grid, and it is the code to paste at `claude.ai/admin-settings/claude-tag`.

**Line 3.** A private channel alone doesn't meet the requirement. The launch step is where Claude is added to channels and Claude Tag is turned on, and it asks for at least one public channel. Create a public pilot channel or choose an existing public one.

**Line 4.** Move this to the top. If our services restrict traffic by IP, the network requirements request should be filed with the network team early, since allowlist approvals take days in many organizations.